Changing the organization name, default capability settings, or the organization-wide system prompt in a Claude Enterprise organization still takes the Owner role, even for a "Custom" member whose custom role includes Identity & Access. That admin permission, at View or Manage, reaches other items on the same page: organization merger requests, restrict organization creation, session settings, the IP allowlist, verified domains and domain memberships, and single sign-on (SSO/SAML, group mappings, provisioning). The partly unlocked page is "Organization and access" in organization settings.